**Swapping in a fake network layer for a quiz generator's tests**

A teacher-tools startup wants its quiz generator's tests to run against canned replies. The team has written a drop-in replacement for `fetch` and needs the Claude client to call it.

By default, the Anthropic TypeScript SDK (`@anthropic-ai/sdk`) requires a global `fetch` function to be defined. A different function can be supplied in two ways. The first hands it to one client:

```typescript
import fetch from "my-fetch";

const client = new Anthropic({ fetch });
```

The second polyfills the global, meaning that it assigns the replacement to `globalThis.fetch`:

```typescript
import fetch from "my-fetch";

globalThis.fetch = fetch;
```

`"my-fetch"` stands for the team's module. If the goal were only to change some options while keeping the same function, the `fetchOptions` object would be the better fit.